**What should my handler do with events it doesn't care about?**

*First time building a webhook endpoint. It's meant to wake a Python worker for a Claude Managed Agents self-hosted sandbox. How do I tell which deliveries should start work, and what do I send back?*

Verify the delivery, look at `event.data.type`, and act only on `session.status_run_started`:

```python
async def handle(raw: bytes, headers: dict[str, str]) -> dict:
    event = client.beta.webhooks.unwrap(raw.decode(), headers=headers)
    if event.data.type != "session.status_run_started":
        return {"status": "ignored"}
    asyncio.create_task(drain())
    return {"status": "accepted"}
```

`client` is `anthropic.AsyncAnthropic(auth_token=environment_key)`, which reads `ANTHROPIC_WEBHOOK_SIGNING_KEY` from the environment for `unwrap()`. `drain()` is your coroutine that empties the work queue. It is started without `await` because a session run outlives the delivery timeout. Keep a reference to the task if your framework may garbage-collect it.